**Signing in to the Claude Console**

The Claude Console is where a person's account for accessing the Claude API lives. Anthropic's tip for signing in to it is to use the same email address as for the Claude account, meaning the account on a free, Pro, Max, Team, or Enterprise plan. Following this tip still leaves two accounts, since the Console account and the Claude account operate independently.